Posture, question 7 of the `/scaffold-commerce-agent` interview in the commerce-builder plugin, has three values. A single store is the default. A marketplace is one where third parties author the listings. A referral surface lists other sellers' offers and hands the customer off to buy, and it owns no cart, payment, or order lifecycle. On a referral surface those systems are marked absent, which removes `checkout` along with the cart, and the handoff becomes the deployment's own presentation extension.